If an AWS Organization enrolls in Enterprise Frontier Safeguards (EFS) or Enterprise Data Controls, a platform's account could inherit those programs. An EFS platform on Amazon Bedrock prevents this by opting its account out of both. The identifiers are `anthropic-edc` for Enterprise Data Controls and `anthropic-efs` for EFS, each passed to the AWS CLI command `put-trusted-access-program-account-enrollment`:

```bash
aws bedrock put-trusted-access-program-account-enrollment \
  --program-identifier anthropic-efs \
  --opt-in disabled \
  --region us-east-1

aws bedrock put-trusted-access-program-account-enrollment \
  --program-identifier anthropic-edc \
  --opt-in disabled \
  --region us-east-1
```